**Does it matter whether I write `inc*` or `inc-*` for my incident channels in Claude Tag? They look the same to me.**

They match different sets of Slack channels. In a Claude Tag channel rule's pattern, `*` matches any run of characters. `inc-*` matches `inc-1234`, while `inc*` also matches `incoming-leads`, because that name begins with the same three letters.

Include the separator whenever you write a prefix pattern. A channel rule grants its bundle in matching channels Claude is in, and it can start Claude's new sessions there on a self-hosted environment. With `inc*`, a channel such as `incoming-leads` could get your incident bundle and run on your runners. The **Matching channels** section of the rule's page lists the channels on the **Channels** tab that fit the pattern.